**Union of bundles in Claude Tag**

Union is the rule Claude Tag uses to combine bundles, the sets of access such as credentials, repository grants, and plugins that admins apply to Slack. A channel sees every bundle that applies at three scopes: the channel itself, its workspace, and **Slack**, which covers all connected workspaces and channels. A narrower scope adds to a wider one and doesn't replace it. Repository grants and plugins follow the same rule, so a channel gets every repository and plugin from any bundle in its chain.